Whether a designed miniprotein is soluble, expresses, aggregates, stays stable or resists proteases has to be measured; a computed descriptor can raise a risk on these points but cannot remove one. A clean profile on liability motifs and charge balance is partly a product of how de novo designs are built, and does not make a design "more developable than anakinra". No computational rule set for the developability of de novo miniproteins has been validated. These cautions accompany the reference ranges in the binder-gauntlet back-tests page of Anthropic's anthropics/life-sciences repository.